**Typo in my prompt sent the agent off refactoring the wrong module, and it's still going. How do I point it at the real task? (Claude Managed Agents, Python)**

Stop it with a `user.interrupt` event, then redirect it with a `user.message`. Both events fit in a single send, with the interrupt first:

```python
client.beta.sessions.events.send(
    session.id,
    events=[
        {"type": "user.interrupt"},
        {
            "type": "user.message",
            "content": [
                {
                    "type": "text",
                    "text": "Instead, focus on fixing the bug in line 42.",
                },
            ],
        },
    ],
)
```

In Claude Managed Agents, which is in beta, the interrupt ends the turn in progress. Your message then starts the agent's next turn after the interrupted one ends. The send call returns once the events are queued, so the agent may keep working for a moment before the interrupt applies.